`allow_any_value: false` on a Claude Enterprise project tag key (beta) limits claude.ai projects to the values on that key's own list, and claude.ai labels the setting **Predefined values only**. With `allow_any_value: true`, labeled **Any value**, a project can take any valid value. Archived values remain excluded even under `true`. A tag key is the reporting category, such as `cost_code` or `team`.